**`extraHeaders` on the PHP client gets replaced, so use a middleware**

`extraHeaders` set on the Anthropic PHP client gives way to any `extraHeaders` that a request has itself, and each `$client->beta` endpoint needing a beta header has them. That rules it out for `X-Api-Key` on Claude API version `2026-10-21`. A middleware moves the key instead:

```php
use Anthropic\Client;
use Psr\Http\Message\RequestInterface;
use Psr\Http\Message\ResponseInterface;

$sendXApiKey = fn (RequestInterface $request, callable $next): ResponseInterface => $next(
    $request->withoutHeader('Authorization')->withHeader('X-Api-Key', $apiKey)
);

$client = new Client(apiKey: $apiKey, requestOptions: ['middleware' => [$sendXApiKey]]);
```